From 189:1 to 324:1 is how far the input-to-output token ratio moved in six months of coding sessions, so far more tokens were being read for every token written. Over the same stretch, the amount of context sent with each request rose 2.6x. Anthropic drew these numbers from aggregate data on developer use of Claude Code between March and September 2026.